Before a node upgrade, a site reliability engineer asks what happens to Claude Managed Agents (CMA) sessions in flight when the process that manages their sandboxes restarts. She was about to write a cleanup job.

`cma-dispatcher serve` handles this at startup. It lists every SandboxClaim labeled `anthropic.com/session-id` and deletes those whose session the API reports terminated or missing. Each remaining claim is picked up where the previous process left it. Only the pod that received the claim's last recorded handoff of a work item can be running the session's work:

- If that pod's worker has exited, the sandbox is suspended.
- If the worker is still running, the pod is watched.
- Any other claim, such as one whose pod is gone or that has no recorded handoff, is watched as awaiting the session's next pod.

This recovery runs once per process.